**Any harm in stuffing guessed names into `anthropic-beta` ahead of time?**

*Our shared HTTP client adds headers to every Claude API call. I'd like to list a few betas we expect to exist, so they kick in whenever they become real. Surely unknown ones get skipped?*

They don't get skipped. The Claude API rejects a request when its `anthropic-beta` header, the opt-in for experimental features, holds a value that it doesn't recognize. You receive a `400` of type `invalid_request_error` instead of a model response, so a guessed name in a shared client would break the calls that carry it. The error message suggests two ways out: consult the documentation at platform.claude.com/docs, or try again without the header. Send only names copied exactly from each feature's documentation, for betas that your organization can access.